**`max_list_cost` rules when changing a session budget**

`max_list_cost` is the cap inside a Claude Managed Agents (beta) session's `budget` object. A session update can move it in either direction, higher or lower than the current cap. The new value must be strictly greater than the session's consumed list cost, which is the running total of what the session has used, priced at public list rates. A value equal to or below that total is rejected with a 400 error:

```
budget.max_list_cost must be greater than the session's consumed list cost
```